If port 8400 on your machine is taken by another program, stop before sending anything to it: that program could read your keys. Free the port, then start the forward to your newly installed self-hosted Claude Managed Agents server again. Clients reach the server at `127.0.0.1` rather than `localhost`, so set `ANTHROPIC_BASE_URL=http://127.0.0.1:8400`. You learn about the conflict because the `--address 127.0.0.1` flag makes this command fail on a held port:

```bash
kubectl -n cma-server port-forward --address 127.0.0.1 svc/cma-server 8400:8400
```